A freelance developer is prototyping a real-estate brochure generator on his laptop. He would like to start calling the Claude API without creating and pasting a secret string. He also belongs to two organizations, his own and a client's, and wants to pick the right one.

The `ant` CLI, Anthropic's command-line tool, has a browser-based sign-in, which is the recommended way to authenticate for local development. With the CLI installed, he runs:

```bash
ant auth login
```

His browser opens. On the first sign-in he selects an organization, a step that applies to people who belong to more than one. After that he selects a workspace. For the brochure project he would choose the client's organization and then the workspace meant for it.

Once he is signed in, the SDK and the CLI use those credentials automatically unless `ANTHROPIC_API_KEY` is set.